**How long can titles and meta descriptions be?**

Under about 60 characters for a title tag and under about 155 characters for a meta description, according to the per-page checks in the audit checklist of the seo-ai-visibility skill in Anthropic's Small Business plugin. Both figures are approximate, and length is only one condition. A title tag passes when it is also present, unique and says what the page is. A meta description, the short summary stored in a page's HTML, passes when it is present, unique and reads like a person wrote it. A short title copied across several pages would still fail on uniqueness.